A solar-panel monitoring company converts dates to native time objects on ingest, then prints them back with milliseconds when checking records of Anthropic's access. Most checks fail.

The Access Transparency transparency log (beta, Compliance API) hashes each event as a leaf whose strings, including `created_at`, `accessed_at`, and `reason_code`, are taken byte for byte as the Activity Feed serves them. Keeping the original strings is the simplest fix. A timestamp re-derived from another representation has to reproduce the served text exactly:

- Both use RFC 3339 in UTC and end in `Z`.
- `created_at` shows no fraction when its microseconds are zero, as in `2025-07-08T18:40:00Z`, and exactly six digits otherwise.
- `accessed_at` shows zero, three, six, or nine fractional digits, whichever is shortest while preserving its nanoseconds exactly.

The two fields round-trip differently, so one shared formatter is not enough.